**Q: After answering my contract question, the Claude for Healthcare plugin asked me how the answer was. What happens to whatever I tell it?**

That follow-up question is part of the normal flow of the plugin's Contract Reasoning skill, which asks how the answer was after delivering it. Your feedback is de-identified and goes into an observations log. The log is part of the skill's local state and is stored alongside its database, by default under `~/.claude/data/healthcare/documents/`. You can share the observations log with the plugin's maintainers.